**Q: The Connector Request Blocks list only gives me 20 items. How do I get the rest?**

Twenty is the default page size of the List Connector Request Blocks endpoint in Claude's beta Connectors API (Claude Enterprise only). Raise it with the `limit` query parameter, which accepts 1 to 1000.

To move through pages, read `next_page` from the response, which is a string or null, and send its value as the `page` query parameter on the next request. The cursor is opaque, so pass it back unchanged.

```bash
curl "https://api.anthropic.com/v1/organizations/connector_request_blocks?limit=1000&page=$NEXT_PAGE" \
    -H 'anthropic-version: 2026-10-21' \
    -H 'anthropic-beta: ce-connectors-2026-09-16' \
    -H "Authorization: Bearer $ANTHROPIC_API_KEY"
```

Leave `page` off for the first request.